Sparse wording can hide a deferred tool from regex tool search in the Claude API. A pattern has to match the tool's name, description, argument names or argument descriptions, and supported models such as `claude-sonnet-4-6` search with broad patterns (`".*weather.*"`), not exact names. Adding common keywords to descriptions makes a tool easier to find, while upper or lower case makes no difference to matching. To check whether a pattern hits, try it in Python with `re.search`:

```python
import re; re.search(r"your_pattern", "tool_name", re.IGNORECASE)
```